A guided setup of the Claude Managed Agents × CopilotKit finance assistant follows three rules: take one step at a time, execute commands for the user wherever possible, and confirm every result before continuing. A user can start it from the demo's directory:

```sh
claude "walk me through setting up this demo"
```

Claude Code gets these rules from the project's `CLAUDE.md`, found at `managed-agents/copilot-kit-ag-ui` in anthropics/claude-quickstarts.